Getting Claude to reach a solution sooner, though not prematurely, depends on stating specifically what finished work looks like. That is the reasoning behind defining clear success and stop criteria for a Claude Code loop, meaning an agent that repeats cycles of work until something tells it to stop. Delba de Oliveira and Michael Segner offer this as a way to set boundaries on token usage in "Loop engineering: Getting started with loops" (June 30, 2026).